**Phished MCP server**

The Phished MCP server is the server behind the Phished connector in the Claude Marketplace. It lets a user connect Claude directly to their Phished tenant, meaning their own Phished environment, and control it. According to Phished's listing, the server gives access to all endpoints in the Phished API. The listing says this access allows a user to "basically control Phished directly from your local Claude instance."